A developer working on a SQL query generator raises Claude Opus 5's effort setting to `xhigh` to handle harder schemas. An older line in her request code still turns thinking off. Every call now fails with a 400 error.

The two settings conflict. Claude Opus 5 runs with thinking, its reasoning before the answer, on by default, and the effort parameter controls how much it thinks. Thinking can be disabled only at effort `high` or below. A request that pairs this setting with effort `xhigh` or `max` returns a 400 error:

```text
thinking: {"type": "disabled"}
```

She has two ways out. Removing the setting leaves thinking at its default of on, so `xhigh` can stay. If thinking must remain disabled, effort has to be `high` or lower.